A freelance integrator named Tomás is quoting a job for a small design studio. The studio wants an internal tool that shows the name of a role when someone types in that role's ID. Before he prices the work, Tomás needs to know whether the client can make such lookups at all.

The part of the Claude API that handles this is the RBAC Roles API, which includes Get RBAC Role (`GET /v1/organizations/rbac_roles/{rbac_role_id}`). Access to it is limited to Claude Enterprise organizations. So the first question Tomás asks the studio is whether its organization is a Claude Enterprise one. If the answer is yes, he can build the lookup on the RBAC Roles API. If the answer is no, that API is unavailable to the studio and the feature cannot rest on it.